When a task in a Claude project depends on an environment variable or a network secret, the thread doing the work needs a way to receive it. Projects, in public beta for Pro, Max, Ultra, Team, and Enterprise plans, run each task as a thread, which is a Claude Code cloud session unless you let Claude use your computer. For threads in the cloud, you provide both environment variables and network secrets by configuring the cloud environment.